Getting data insights directly in Claude is possible for people who keep their work in a Hex workspace. The route is a connection between that workspace and Claude, described on the listing as "Connect to your Hex workspace to get data insights directly in Claude." The plugin that makes this connection is called Hex, and it appears among the plugins on the Claude marketplace at claude.com/marketplace/plugins/hex.